**My last `user` message has a progress update, I left out Claude's response, and newer output arrived. Merge or overwrite? And must I strip "so far"?**

Merge. For an async tool call on the Claude API, replace the progress update with one block that holds the output of both results and takes the `status` of the new one, whether running or final. Overwriting with the new output alone loses what the update carried.

```json
{
  "type": "tool_result",
  "tool_use_id": "toolu_01",
  "content": "Job 12: 120 of 228 tests done so far. FAILED test_login. Job 12: 227 passed, 1 failed: test_login",
  "status": "completed"
}
```

"So far" can stay. A progress update is a late result, and the API tells Claude a late result's `status`.